**Design note: checks and error codes for MCP resource requests**

This note sets out how a server and client built on Model Context Protocol (MCP) version 2026-07-28 handle requests for resources, the URI-identified data that servers expose as model context. MUST marks a requirement and SHOULD a recommendation.

**Server checks**

| Check | Level |
|---|---|
| Validate all resource URIs | MUST |
| Sanitize file paths against directory traversal attacks when serving `file://` resources | MUST |
| Encode binary data properly | MUST |
| Implement access controls for sensitive resources | SHOULD |
| Check resource permissions before operations | SHOULD |

The permission check is meant to come first, so the handler runs it ahead of the operation and not afterward.

**Server errors**

Failures are reported as JSON-RPC errors. A request for a resource that does not exist MUST produce code `-32602`, the Invalid Params code. A fault inside the server SHOULD produce `-32603`. The not-found response can name the missing URI under `error.data.uri`, as here:

```json
{"jsonrpc": "2.0", "id": 5, "error": {"code": -32602, "message": "Resource not found", "data": {"uri": "file:///nonexistent.txt"}}}
```

**Client handling**

| Code received | Meaning |
|---|---|
| `-32602` | Used for a missing resource in version 2026-07-28 |
| `-32002` | Resource not found, as used by earlier protocol versions |
| `-32603` | Internal server error |

The client SHOULD accept `-32002` alongside `-32602`. The older code is kept on the receiving side for backwards compatibility, so that a not-found reply in the style of an earlier protocol version is still understood.